Marisol runs a small candle shop and wants to look at competitors' ads from her browser. She added QuickDesign as a custom connector in claude.ai, using the address `https://app.quickdesign.io/api/mcp`, but got the message "Connector failed to authorize".

QuickDesign reaches claude.ai through MCP, a remote server that gives chats its `quickdesign_*` tools. Connecting it relies on an OAuth step: claude.ai opens a popup to `my.quickdesign.io/mcp/authorize`, where she logs in and clicks Allow. The QuickDesign skill's troubleshooting guide names the likely cause of this error as the browser blocking that popup or blocking third-party cookies.

The guide offers two fixes. Marisol can allow popups for claude.ai, or she can try the connection in an Incognito window. The skill notes that browser extensions sometimes block third-party cookies, which is its reason for suggesting a private window.